**Q: So a command sandboxed by srt's MXC backend doesn't inherit the environment variables from my Windows user profile?**

That's right, it never gets them. Under the experimental MXC backend of the Anthropic Sandbox Runtime (srt), selected with `windows.backend: 'mxc'`, the child process's environment is sealed. It contains three things: a fixed set of Windows variables, the proxy settings and srt's own variables.

The user's profile environment is never part of it. A tool that expects a variable you defined for your own Windows account, outside those three groups, will not find it when it runs as a sandboxed command. The srt README lists this behaviour among the backend's known limitations.